`name` and `config` are what `client.beta.environments.create` takes in the Anthropic Python SDK. The first is a string and the second is a dict describing the environment. The result is a Claude Managed Agents environment whose `id` carries the prefix `env_`, and sessions later receive that value as `environment_id`. A cloud example:

```python
environment = client.beta.environments.create(
    name="my-dev-env",
    config={
        "type": "cloud",
        "networking": {"type": "limited", "allow_package_managers": True, "allow_mcp_servers": True},
    },
)
print(environment.id)  # env_...
```